Turning thinking off on Claude Sonnet 5.5 doesn't work through `{type: "disabled"}`, which the Claude API answers with a 400. Developers have two routes. One keeps thinking on and reduces the effort level. The other stops Claude Sonnet 5.5 from thinking before it responds, while its brief notes between tool calls are still returned in thinking blocks. That second mode is named `between_tools`:

```json
{"thinking": {"type": "between_tools"}}
```